**Declining an MCP input request without printing JSON**

A hook script can refuse an MCP server's mid-task request for user input in Claude Code using only its exit status. From the server's side the result is identical to `"action": "decline"`: it gets `decline`. The exit status also takes priority over printed output, because a `hookSpecificOutput` object from the same hook is disregarded. For an Elicitation hook, the status that does this is code 2:

```bash
exit 2
```